Python format specifiers such as `:,.2f` and `:.2f` prepare the summary figures in the Claude Cookbook notebook "Claude Skills for financial applications". Totals, returns, Sharpe ratio, beta and the top 5 holdings are computed or read in Python, then placed in the prompt already formatted. As a result, the Excel file from the `xlsx` skill and the PowerPoint file from the `pptx` skill draw on the same underlying data.

```python
top_holdings = portfolio_df.nlargest(5, "market_value")
prompt = f"""
- Total portfolio value: ${portfolio_data["total_value"]:,.2f}
- Sharpe Ratio: {portfolio_data["performance_metrics"]["sharpe_ratio"]:.2f}
"""
```